A developer at an architecture practice builds a button that removes outdated floor plans from a shared claude.ai project. An architect had attached one plan to a message, and the developer expects one removal to clear the file entirely.

Two files are involved. In the new projects experience, when a user attaches a file to a message in a project, the project holds its own copy. The Compliance API, available to Claude Enterprise organizations, can remove that copy in two ways: Delete file deletes one project attachment given the file's current ID, and Delete project deletes the project with its attachments. Both need a Compliance Access Key with `delete:compliance_user_data`. Either route can leave the file that the user uploaded.

The button's confirmation should therefore say that the project's copy was deleted, and that the architect's uploaded file can remain.